Turning a business question into SQL and then into an answer starts with knowing how the warehouse is modeled. In Claude Cowork, the skill that reads the warehouse model first, then writes the query and responds to the question, is named `/write-query`. It belongs to the Data plugin, which supplies it along with other warehouse-and-BI skills as a starting point for analysts.